**745 or 974: the figure for Claude Sonnet 4.6**

*A teammate says Claude's text editor tool always costs 974 extra input tokens. We're on `claude-sonnet-4-6`. Is he right?*

Not for your model. With `text_editor_20250728`, Claude 4.6 and earlier models, including Claude Sonnet 4.6, take 745 additional input tokens for the text editor tool, counted on top of the base tokens of the Messages API request. The 974 your teammate remembers is real, but it applies to Claude 4.7 and later models and to Claude Mythos Preview. The overhead therefore depends on the model as well as the tool version: use 745 while you stay on Claude Sonnet 4.6, and switch to 974 if you move to a Claude 4.7 or later model.